The device you plan to test on affects which Xcode you need. An iPhone Duo simulator calls for at least Xcode 27.1, and that version alone isn't the full list of prerequisites. Apple TV and Apple Vision Pro simulators, used for tvOS and visionOS apps, also come with extra requirements. In general, the recommendation is either Xcode 26.x or Xcode 27, and both work with the iOS Simulator pane, in public beta in Claude Code Desktop on macOS.